**Setting Default Claude Code Managed Settings Through the Claude API**

The Claude API has an endpoint named Update RBAC Group Default Claude Code Managed Settings. It is called with the POST method at `/v1/organizations/claude_code/managed_settings/rbac_group_default`, and it does one of three things: it sets the default Claude Code managed settings, it replaces them, or it clears them when the caller sends `null`.

The endpoint belongs to the Claude Code Managed Settings API. That API is in beta, and only Claude Enterprise organizations can use it. Because of the beta status, every request has to carry the header `anthropic-beta: ce-claude-code-managed-settings-2026-10-06`. If the header is missing, or if the organization has not been enabled for this beta, the response is `404`.

Authentication is narrow. The credential the endpoint accepts is an organization-level Admin API key that holds the `write:claude_code_managed_settings` scope.

The request body has one parameter, `settings`. Its value is a JSON object containing the complete settings document, meaning the full set of Claude Code managed settings that should be the default. Whatever document was stored before is replaced by the one sent, so the caller supplies the entire document on each write and does not send only the changed part.